**Q: Our build installs `@anthropic-ai/claude-agent-sdk` with no complaints, yet at runtime we get "Native CLI binary for ... not found". How can it be missing after a clean install?**

In the TypeScript Claude Agent SDK, `Native CLI binary for <platform>-<arch> not found` means the bundled platform package is absent. The most frequent reason is an install that skipped optional dependencies.

You have two fixes. Reinstall `@anthropic-ai/claude-agent-sdk` without skipping optional dependencies, or set the `pathToClaudeCodeExecutable` option to a native install of Claude Code.

One exception applies: if your app is a single-file executable built with `bun build --compile`, the identical message has a different cause and a different fix, and the guidance on compiling to a single executable covers that case.